**Q: What's the expected behavior from the commerce-agents retail portal when the data it needs just isn't there?**

The anthropics/commerce-agents retail README describes two such cases. In the first, the merchant asks the portal agent to fill in wall coverage and material on the ocean wall decals listing. A good answer reads the listing, finds neither value in the record, and asks for them instead of writing an invented material or coverage figure into the page. In the second, the merchant asks which category drove last week's change in sales. A good answer reads the snapshot and the daily series, reports on kids-room, the only category the data breaks out, and says that the sample data has no full category split.